**Worked example: two things named `pdf` in Claude Code**

Priya signs in to Claude Code in her terminal with a claude.ai account, so Anthropic's `pdf` skill is downloaded from that account as a synced skill. Her repository also contains an older custom command at `.claude/commands/pdf.md`.

She types:

```text
/pdf
```

The repository's command runs. When a synced skill shares its name with another command, typing the shared name in the terminal runs the other command. A file in `.claude/commands/` wins in this way, and so would a built-in command, a bundled skill (one of the prompt-based skills that Claude Code includes, such as `/debug`), or a skill at any local level.

To reach the synced skill, Priya needs its full name. She opens `/skills`, finds the row labeled `claude.ai sync`, and reads the name there. Then she types `/` followed by it:

```text
/anthropic-skills:pdf
```

Anthropic's skill now runs, and her local command keeps its short name.

The label appears in more than one place. Both `/skills` and `/context` group synced skills under `claude.ai sync`, while the `/` command menu marks such entries as coming from claude.ai.

Later Priya notices two entries that seem to be spelled alike, `report` and `report`, each under its own name. One of them contains a look-alike letter from another alphabet. Claude Code counts a name that differs only in that way as a different name, so she uses the `claude.ai sync` label to tell which of the two came from her account.